What interleaved thinking alters is placement. This Claude Platform feature lets thinking appear after tool results, where otherwise it would appear only at the start of Claude's turn. It is not a prerequisite for multi-step tool use. A model such as Claude Opus 5.6 can chain one tool call after another whether the feature is in effect or not.